**Checking what Claude kept from an imported export (legacy memory)**

Pasted export text is processed after submission: once a user on Claude's older, legacy memory experience clicks "Add to memory," Claude picks out the key information and records each piece as a separate memory edit. Reviewing those edits shows what the experimental import captured from the previous AI provider. The control that lists them for review is "Manage edits." Importing isn't currently available to Enterprise plans that use legacy memory.